**The team lead in Claude Code agent teams**

The team lead is the Claude Code session that runs an agent team, a group of Claude Code instances working together. It handles team coordination, assigns tasks and delegates work to the other sessions, called teammates. All of this follows from the instructions you give it in natural language. Agent teams are experimental and disabled by default; setting `CLAUDE_CODE_EXPERIMENTAL_AGENT_TEAMS=1` in settings.json or your environment turns them on.